**Briefing: the limits written into Claude Code's commit-push-pr command**

The anthropics/claude-code repository on GitHub holds a Claude Code command file, `.claude/commands/commit-push-pr.md`, described in its frontmatter as "Commit, push, and open a PR". Frontmatter is the settings block at the top of the file, enclosed by lines of three dashes. The command limits Claude in two places: once in that block, and once in the written instructions.

*The tool list.* The frontmatter's `allowed-tools` field names six Bash command patterns:

```
---
allowed-tools: Bash(git checkout --branch:*), Bash(git add:*), Bash(git status:*), Bash(git push:*), Bash(git commit:*), Bash(gh pr create:*)
description: Commit, push, and open a PR
---
```

Five of the six patterns are git commands: `git checkout --branch`, `git add`, `git status`, `git push` and `git commit`. The sixth, `gh pr create`, is the command that the file names for creating the pull request.

*The response rule.* The last item in the command's task list concerns how Claude answers. It reminds Claude, "You have the capability to call multiple tools in a single response," and continues, "You MUST do all of the above in a single message." The work it refers to is the branch, commit, push and pull request steps listed before it. Three prohibitions follow. Claude is told not to use any other tools, not to do anything else, and not to send any text or messages apart from those tool calls. The reply that the command asks for therefore consists of tool calls only, with no summary or commentary added.